Request and response objects in the Anthropic Java SDK, the Java client library for the Claude API, are immutable: once created, they expose no setters. Most of these classes provide two tools instead. A builder assembles a new instance field by field, and `toBuilder()` takes an existing instance and turns it back into a builder, from which a modified copy can be built. `MessageCreateParams` is one class that works this way. Unions and enum-like classes are the exceptions, since they offer neither tool.